Clearly defined roles on human-agent teams at Anthropic have four features, according to its article "Building effective human-agent teams." There is an agreed-upon task set, in which the team's humans and agents agree on who does what. Humans and agents work in the same shared threads, so anyone can pick up where anyone left off. Both have access to the right tools for their respective jobs. Agents' roles and scopes are described.